Samir heads customer success at a scheduling software firm. Claude has analyzed the company's feedback and ranked the main pain points, but the ranking blends large accounts with small shops. He worries that the roadmap serves whichever group sends more comments.

After an initial feedback analysis, Claude can break the results down by segment, meaning any meaningful group of users. It identifies which issues matter most to each group, which helps in prioritizing high-value users or unique needs. Samir follows up in the same conversation:

```
Take the top three pain points and show me how they differ between
enterprise and SMB customers. Are we solving the right problems for
our highest-value segment?
```

SMB stands for small and medium-sized businesses. The comparison shows Samir how patterns differ between the two groups.